# Running Claude Code without an interactive session

The Agent SDK exposes the machinery behind Claude Code: the same tools, the same agent loop, and the same context management. It comes in two forms. One is a command-line form, `claude -p`, suited to scripts and CI/CD. The other is a pair of packages, for Python and TypeScript, that give full programmatic control, including structured outputs, tool approval callbacks, and native message objects.

The command-line form needs only the `-p` flag (long form `--print`) and a prompt. A question about a codebase prints its answer:

```bash
claude -p "What does the auth module do?"
```

A task that changes code can list the tools to auto-approve:

```bash
claude -p "Find and fix the bug in auth.py" --allowedTools "Read,Edit,Bash"
```

Scripts learn the outcome from the exit code, which is 0 when the run succeeds and non-zero when it fails. Error text can arrive on either stream. Claude Code writes an invalid-flag error to stderr before the run begins, but certain failures inside the run, missing authentication among them, are printed on stdout as the result.

By default, a `-p` run discovers and loads what an interactive session would: hooks, skills, custom commands, subagents, MCP servers, auto memory, and CLAUDE.md, including whatever is configured in the working directory or in `~/.claude`. Adding `--bare` skips that auto-discovery, which shortens startup time.